Cheaper and faster Claude API calls can come from storing the prefix of a prompt in a cache, a capability named prompt caching. Anyone who also trims conversation history with context editing has a second thing to keep in mind: those edits and the cache interact. Context editing is in beta and covers two server-side strategies, tool result clearing (`clear_tool_uses_20250919`) and thinking block clearing (`clear_thinking_20251015`), each of which clears specific content from the history.